**Glossary: credential terms in Claude Managed Agents, with Ruby SDK calls**

All calls below are in the `client.beta` namespace of the `anthropic` gem.

**Vault.** A container of credentials for MCP servers. One workable model is a vault per end user, tagged with your own user ID:

```ruby
vault = client.beta.vaults.create(
  display_name: "Alice",
  metadata: {external_user_id: "usr_abc123"}
)
```

The returned ID has the form `"vlt_01ABC..."`. Alice's Slack OAuth credential is then added to this vault.

**`vault_ids`.** The argument of `client.beta.sessions.create` that attaches vaults to a session, written `vault_ids: [vault.id]`. A GitHub MCP credential reaches a session this way.

**`authorization_token`.** The token field of a `github_repository` resource, the hash that mounts a repository in a session. It is written in that hash directly, which sets it apart from the GitHub MCP credential held in a vault. A session can use both at once.

**`mcp_server_url`.** The address of the MCP server that an `mcp_oauth` credential is for, such as `"https://mcp.slack.com/mcp"`. It is a direct key of the credential's `auth` hash.

**`token_endpoint`.** The second URL in an `mcp_oauth` credential: the OAuth token endpoint, such as `"https://slack.com/api/oauth.v2.access"`. It belongs one level lower, in the `refresh` hash within `auth`.

```ruby
auth = {
  type: "mcp_oauth",
  mcp_server_url: "https://mcp.slack.com/mcp",
  # access_token and expires_at also go here
  refresh: {
    token_endpoint: "https://slack.com/api/oauth.v2.access"
    # client_id, scope, refresh_token, token_endpoint_auth also go here
  }
}
```

**Archiving a vault.** The call `client.beta.vaults.archive(vault.id)`, whose positional argument is the vault ID.